**Scripting an S3 registration with Python**

A team that manages many workspaces may prefer code to the Claude Console when setting up customer-owned storage for Enterprise Frontier Safeguards (EFS), a beta. Registration needs a display name plus the provider type, AWS account ID, bucket name and region. In the Anthropic Python SDK, these go to `external_storage.create`, found under `client.beta.organization`, and the result reports the new record's ID and status.

```python
import anthropic

config = {
    "type": "aws",
    "account_id": "111122223333",
    "bucket_name": "acme-claude-retention",
    "region": "us-east-1",
}
storage = anthropic.Anthropic().beta.organization.external_storage.create(
    display_name="Claude retention",
    provider_config=config,
)
print(f"id: {storage.id}")
print(f"status: {storage.status.type}")
```